Session threads belong to Claude Managed Agents and should not be confused with message threads. A message thread is part of the Messages API, where it is in beta: you add the `thread` parameter and the `message-threads-2026-08-12` header to a request, and the server keeps the conversation for a short time so that later turns send only new messages. The shared word "thread" names two different features.